# Briefing: Four Best Practices for Skill Instructions

Anthropic's "The Complete Guide to Building Skills for Claude" lists four best practices for the instructions in SKILL.md, the main file of a skill.

**1. Be specific and actionable.** The guide rejects "Validate the data before proceeding." and offers this in its place:

```markdown
Run `python scripts/validate.py --input {filename}` to check data format.
If validation fails, common issues include:
- Missing required fields (add them to the CSV)
- Invalid date formats (use YYYY-MM-DD)
```

**2. Include error handling.** The sample is a "Common Issues" section for a failed connection to an MCP server, the component that provides tool access to a service:

```markdown
## Common Issues

### MCP Connection Failed
If you see "Connection refused":
1. Verify MCP server is running: Check Settings > Extensions
2. Confirm API key is valid
3. Try reconnecting: Settings > Extensions > [Your Service] > Reconnect
```

**3. Reference bundled resources clearly.** Bundled resources are files shipped in the skill folder. The sample pointer gives the file's path, the moment to consult it and its contents:

```markdown
Before writing queries, consult `references/api-patterns.md` for:
- Rate limiting guidance
- Pagination patterns
- Error codes and handling
```

**4. Use progressive disclosure.** SKILL.md should stay focused on core instructions. Detailed documentation moves to the `references/` folder, and SKILL.md links to it.

The third and fourth practices work as a pair. Progressive disclosure takes detail out of the main file, and a clear reference tells the reader of SKILL.md where that detail is kept and when it is needed.